`/claude-api hillclimb` is a command that starts a guided workflow for hill-climbing on an eval. An eval here is a repeatable measurement of how well an app built on Claude performs, and hill-climbing means improving that app in iterations while the eval stays fixed. The workflow runs the eval, examines the failures, changes the codebase and runs the eval again.

```
/claude-api hillclimb
```